`BucketName` and `OrganizationId` are two parameters of the Enterprise Frontier Safeguards (EFS) CloudFormation storage template that must match values held elsewhere. The first names the S3 bucket the stack creates, using lower-case letters, digits and hyphens but no dots, and equals the name entered in the Claude Console or given to the company that registers the bucket. The second is the Anthropic organization id, such as a lower-case hyphenated UUID, and not an AWS Organizations id. The roles demand an external id made from it on every assume-role call, so any other value leaves Anthropic unable to use them.